Work done inside a claude.ai project yields no labels on a local session when that is where its latest Claude API call was made. The outcome matches when that call was untagged, when the Claude Enterprise organization isn't eligible for tags, or when it uses a customer-managed encryption key, and other cases are possible. For such sessions on users' machines, the Claude Compliance API returns `tags` as `{}`.